**Can I fetch invites for two different roles at once, or do I have to make a request per role and merge them myself?**

One request is enough. List Invites (`GET /v1/organizations/invites`, in the Claude API's beta organization API) has a `roles[]` query parameter that keeps only invites whose `role` equals one of the values you supply. Repeat it for each role; the values are OR'ed, so an invite matching any of them is returned.

```
GET /v1/organizations/invites?roles[]=admin&roles[]=developer
```

The accepted role names depend on the organization type. The `admin` and `developer` values above are for Console and API organizations, while Claude Enterprise organizations accept a different set, including `owner` and `membership_admin`.